Kwame looks after cloud access for a university IT department and is cleaning up old AWS roles. Before he removes one, he wants to see whether it shows up on an agent run that a lab still cares about.

He fetches the run with Get Session (Amazon Bedrock), the beta Claude API endpoint that retrieves a Managed Agents session by `GET /anthropic/v1/sessions/{session_id}`. In the sample response, two fields identify AWS IAM roles by ARN (Amazon Resource Name):

```json
"created_by": {
  "arn": "arn:aws:iam::111122223333:role/ExampleRole",
  "role_id": "AROAEXAMPLEID",
  "type": "role_actor"
},
"execution_identity": {
  "role_arn": "arn:aws:iam::111122223333:role/ExampleRole",
  "type": "aws_role"
}
```

The key names differ between the two. `created_by` has type `role_actor` with `arn` and `role_id`, whereas `execution_identity` has type `aws_role` with `role_arn`. Kwame compares his role against both `created_by.arn` and `execution_identity.role_arn`.